A legal operations lead wants the regulatory summary sent to a different channel and wants to check where her team tracks comment deadlines. She is unsure which part of the settings covers each.

The regulatory-legal plugin in Anthropic's claude-for-legal repository splits these between two profile groups. Feed configuration covers regulator feeds, paid feed connectors, the cadence of the `/reg-feed-watcher` sweep (the skill that checks regulators' feeds), and the digest channel. Workflow covers matter workspaces, the open gaps tracker, the comment deadline tracker and the digest publication cadence.

So the channel change belongs under Feed configuration, and the comment deadline tracker sits under Workflow. Both groups appear in the map that `/regulatory-legal:customize` shows, and she can pick either one to edit.